The cold-start-interview skill of Anthropic's regulatory-legal plugin (claude-for-legal repository) builds a materiality threshold by walking the user through eight examples and asking whether each should arrive immediately, in a weekly digest, or not at all. The examples are a final rule from a watched regulator; a proposed rule (NPRM) with its comment period open; an enforcement action against a company in the user's sector; one against a company outside the sector for something the user does; a commissioner's speech signaling priorities; an agency blog post; a settlement with no admission of wrongdoing; and new sub-regulatory, non-binding guidance.